A verified JWT does not guarantee a successful Workload Identity Federation (WIF) exchange on Claude Platform. A `sub` value that differs only in letter case fails `subject_prefix`, and an `aud` claim with no exactly equal element fails `audience`; either one yields `401 authentication_error`. Decoding the token and lining its claims up with the rule's settings reveals the difference. Those settings live in the federation rule's `match` block.